`computer_access_enabled` is a Boolean effective setting returned by the Compliance API endpoint `GET /v1/compliance/organizations/{organization_id}/settings`. Admins know it as "Computer access". It reports whether members can let Claude access the files, apps and browser on their computer from scheduled tasks, from Claude on the web or from the Claude mobile apps. Claude Code Remote Control has a separate entry, `claude_code_remote_control_enabled`.